Lovable traces its origin to early 2023, when Anton Osika, its CEO and co-founder, built a weekend side project to help developers move faster with AI. He posted it to GitHub as an open-source experiment. It went viral, but the people who showed up to use it weren't the developers he had built it for. A few days later he woke up certain that building software would take "a completely new type of interface," and that morning he and co-founder Fabian Hedin mapped out what would soon become Lovable.